**The `prepaid` entry type**

`prepaid` is the entry type for amortizing prepaid expenses in the `journal-entry` skill of Anthropic's finance plugin. The skill has Claude pull the prepaid amortization schedule and calculate the period's amortization for each prepaid item. Expense accounts are debited by type, such as insurance, software or rent, and the prepaid expense accounts are credited.